Line-by-line access to the HTTP body of a Messages API response is available in the Anthropic Python SDK, apart from the feature that streams Claude's output as events. Headers such as `request-id` can be read from the same response object. The call must sit in a `with` statement, because the context manager guarantees that the response gets closed. The property to call through is `.with_streaming_response`:

```python
from anthropic import Anthropic

client = Anthropic()

with client.messages.with_streaming_response.create(
    max_tokens=1024,
    messages=[{"role": "user", "content": "Name three rivers."}],
    model="claude-opus-5-6",
) as response:
    request_id = response.headers.get("request-id")
    for line in response.iter_lines():
        print(request_id, line)
```